At a 3D-printing shop, a Python script asks `claude-opus-5-6` to read a filament maker's settings page and check a printer through the shop's own function. The first reply has no final answer, only two requested calls, and the script exits there.

The turn mixes a server tool (`web_fetch`, which the Claude API runs) with a client tool, and it needs a second request. With the Anthropic Python SDK, build `tool_results` from the client `tool_use` blocks, confirm the stop reason, and resend with the same `tools` list and the original `messages`:

```python
tool_results = [
    {"type": "tool_result", "tool_use_id": block.id, "content": "Printer 2: idle"}
    for block in response.content
    if block.type == "tool_use"
]

if response.stop_reason == "tool_use" and tool_results:
    continuation = client.messages.create(
        model="claude-opus-5-6",
        max_tokens=4096,
        tools=tools,
        messages=[
            *messages,
            {"role": "assistant", "content": response.content},
            {"role": "user", "content": tool_results},
        ],
    )
```

A deferred fetch runs on this request, and its `web_fetch_tool_result` is the first block of `continuation.content`.